**Haiku plus an advisor vs. moving to a bigger model: how do the costs rank?**

*Haiku isn't quite smart enough for us. Budget is tight.*

The advisor setup sits in the middle. Haiku alone is cheapest. Haiku as the executor with an Opus or Fable advisor costs more than that, but less than switching the executor to a larger model. This arrangement uses Claude Platform's advisor tool (beta, header `advisor-tool-2026-03-01`): the executor is the model doing the work, and the advisor is a higher-intelligence model that it consults mid-generation for a plan or course correction. It's the suggested configuration for Haiku users who want a step up in intelligence. Results vary by task, so run an evaluation on your own workload.